**The Add channel button on Claude Tag's spend limits page**

Add channel is a button on the spend limits page in Claude Tag's admin settings, introduced with the Claude Code 2.1.286 release of September 30, 2026. It allowed a spend limit to be set on any channel, private channels included. The channel is identified in one of two ways: by its channel ID or by its Slack link.